An engineer at a drone-mapping startup writes all internal tooling in Rust. She wants a small program that registers the company's Amazon S3 bucket with Anthropic, but the organization-management methods aren't available in her project, and she is considering raw HTTP calls.

The Anthropic Rust SDK has those methods; they sit behind a feature named `admin`. Enable it with:

```bash
cargo add anthropic --features admin
```

This switches on the SDK's Admin API methods, which she needs for customer-owned storage. That capability belongs to Enterprise Frontier Safeguards (beta) and keeps a workspace's Sealed Safety Data in a bucket in your own cloud account. To authenticate, she sets `ANTHROPIC_AUTH_TOKEN` to an access token with the `org:admin` scope, from an account with the admin role, and unsets `ANTHROPIC_API_KEY`.